Enterprise Frontier Safeguards (EFS) is a form of zero data retention (ZDR) that a Claude Platform workspace can use. It is in beta. In a workspace that uses EFS, the workspace's Sealed Safety Data is written to storage that you, the customer, own. EFS is a separate arrangement from legacy zero data retention (Legacy ZDR), although both count as ZDR.